**Q: We've finished discovering what our agent needs with the NVIDIA OpenShell policy quickstart. How do we lock it down before production?**

The `openshell-policy` reference in anthropics/claude-quickstarts (`managed-agents/self-hosted-sandboxes/openshell-policy`) calls this step Freeze, between Discover (staging) and Run (production). Commit the profile's starting policy, `policy.yaml`. Set `proposals: false`, which is the default, and restart the reviewer service, because it reads `agentpolicy.yaml` only when it starts.

Then narrow the ceiling, the signed file stating the most network access that kind of agent may ever hold. Cut it to what Discover showed the agent needs, leaving room only for what you expect it to need next, and sign it again:

```sh
make sign PROFILE=<name> KEY=<file> SIGNER=<you@corp>
make check
```

A ceiling much wider than the starting policy buys nothing in Run, where nothing can grow into it.